The Customer Support plugin in `anthropics/knowledge-work-plugins` organizes its connectors into seven categories. Each category has a placeholder, a short token that plugin files use to mean whatever tool the user connects for that purpose:

| Category | Placeholder |
|---|---|
| Chat | `~~chat` |
| Email | `~~email` |
| Cloud storage | `~~cloud storage` |
| Support platform | `~~support platform` |
| CRM | `~~CRM` |
| Knowledge base | `~~knowledge base` |
| Project tracker | `~~project tracker` |

Every placeholder begins with two tildes and is followed by the category's name.